Restricting a file listing to a single Claude Managed Agents session (beta) takes both a filter and a header. The filter carries the session ID, and it depends on `managed-agents-2026-04-01` being sent explicitly with the request. Python code supplies the two together:

```python
files = client.beta.files.list(scope_id="sesn_abc123", betas=["managed-agents-2026-04-01"])
```

TypeScript and Ruby use that method name too. Other clients use `$client->beta->files->list()` in PHP, `client.beta().files().list()` in Java and Rust, `client.Beta.Files.List()` in Go and C#, and `ant beta:files list` in the CLI. The request is `GET /v1/files` with `scope_id`.